# How to set up a development environment for the Claude Cookbooks

The Claude Cookbooks (GitHub repository anthropics/claude-cookbooks) collect code and guides for developers building with Claude. Contributors need Python 3.11 or higher and a package manager. The repository's CONTRIBUTING.md recommends uv and also accepts pip.

**Step 1. Install uv.** Use either the install script or Homebrew:

```bash
curl -LsSf https://astral.sh/uv/install.sh | sh
# or
brew install uv
```

**Step 2. Clone the repository** and move into it:

```bash
git clone https://github.com/anthropics/claude-cookbooks.git
cd claude-cookbooks
```

**Step 3. Install dependencies.** The uv command creates a virtual environment and installs the dependencies into it. The pip command is the alternative.

```bash
uv sync --all-extras
# or
pip install -e ".[dev]"
```

**Step 4. Install the pre-commit hooks.** These are checks that run automatically before each commit. In this repository they format code with ruff, a Python linter and formatter, and they validate notebook structure. When a hook fails, fix the issues and try the commit again.

```bash
uv run pre-commit install
# or
pre-commit install
```

**Step 5. Add a Claude API key.** Copy the example environment file, then edit `.env` and put your key in it:

```bash
cp .env.example .env
```

Notebooks in the repository should take the key from an environment variable:

```python
import os
api_key = os.environ.get("ANTHROPIC_API_KEY")
```